# Pre-launch checklist for a Compliance API integration

Confirm each item before an integration with the Claude Compliance API goes to production.

**Feed ingestion**

- [ ] The catch-up job, which fetches Activity Feed records added since the last poll, starts from its stored cursor and calls `GET /v1/compliance/activities?before_id={cursor}&limit=5000`.
- [ ] Each pass stores `page.data` and updates the cursor to `page.first_id` only when that value is not null.
- [ ] The loop exits when `has_more` is false, and the cursor is persisted after the exit.
- [ ] Key rotation does not reset the stored cursor, since cursors remain valid across it.

**Deletion**

- [ ] Any workflow able to call a Compliance API `DELETE` endpoint, such as one enforcing data loss prevention rules, retrieves and archives the target content beforehand. A hard-delete is permanent and has no recovery window.
- [ ] The team knows that remote session transcripts (cloud sessions, other than Claude Tag) have no default retention period. Users control them by default, and the organization's retention policy also applies to sessions that Claude starts from a chat.
- [ ] If chat content or remote transcripts must survive deletion, as under a legal hold, chat, file, artifact and remote session content is archived at ingestion. The API cannot return deleted content.

**Archive scope**

- [ ] Every archived data type has a reason: a horizon beyond 6 years, a short content or custom retention period, a legal hold, Claude Tag transcripts that must be kept, or a possible hard-delete.
- [ ] Data with no such reason is fetched directly from the API when needed, and no parallel copy is maintained.